`/kb-article`, a skill in Anthropic's customer-support plugin, tells Claude to look up the full context whenever a ticket reference is provided. From the connected support platform, Claude pulls the ticket thread, the resolution, and any internal notes. It checks the knowledge base for a similar existing article, which decides between updating that one and creating a new one. It also checks the project tracker for a related bug or feature request.